An agent loop that returns the model's thinking blocks on each call, and also edits old turns or swaps its tool list midway, needs rework before running on Claude Haiku 5.5. Within one Messages API conversation, the `tools` definition, the `system` prompt and past `messages` should not be modified between requests once thinking blocks are being passed back. New content goes only at the end, a pattern called keeping the conversation append-only.